The confirm stage closes an eval-driven cost search for a Claude app by running the selected configuration fresh, against criteria registered in advance. It can reverse what selection appeared to show. A measured frontier-hard winner was chosen on a score of 11 of 20, and three new runs with nothing changed returned 11, 6 and 11. That spread failed the stability clause in the pre-registration. The result to lead with therefore became the confirm's number, and the selection round's figure lost its claim to the headline.